The cost-score plane plots each configuration of a Claude app by what it costs and how well it scores on the app's eval. On that plane, measured cost-reduction comparisons gave a consistent result: a single strong model running at the right effort level beat every multi-model team shape that was tested. The finding comes from representative benchmark evals, so a developer should re-measure on the app's own eval before relying on it.